Charging a customer or logging spend for a Claude API call with thinking requires the billed token count, not an approximation. The per-event numbers that stream during reasoning, found in the beta `estimated_tokens` field of `thinking_delta` events under the `thinking-token-count-2026-05-13` beta header, are estimates for showing how much Claude has thought. They shouldn't feed an invoice or a spending record. Billed tokens are found in `usage`.